The Claude Code champion kit sets a weekly time budget for the champion, the engineer who helps a team adopt Claude Code:

- Posting wins and prompts: about 15 minutes
- Answering questions in a shared channel: about 20 minutes
- Hosting a weekly show-and-tell thread: about 5 minutes
- Optional pairing or walkthroughs: 0–30 minutes

All four activities are intended to fit inside a normal working week, and the kit suggests setting these expectations with yourself and with your lead.